**Thinking type `between_tools`**

`between_tools` is a thinking type described in the Claude platform's beta Models API reference. It turns thinking off, and any short progress updates the model writes between tool calls come back as thinking blocks. The matching entry in `BetaThinkingTypes` is false exactly when a request that sends `between_tools` gets a 400 from that model. The reference adds a warning: such a request can still be rejected for another reason, such as an effort level the model does not allow with thinking off.